A meal-planning app's ops engineer builds a spend chart for her Claude Console organization. At noon it shows almost nothing for the morning, and last month's total has shifted since she exported it.

Both symptoms follow from how the Usage and Cost Analytics API (in beta) refreshes data. Data typically refreshes within 4 hours of the underlying usage and can take up to 24 hours. Every response carries a `data_refreshed_at` timestamp: usage after that time is missing or partial, and earlier usage might be incomplete too. If no data is available for any part of the requested range, `data_refreshed_at` is `null` and `data` is empty.

Values can also change later, and no fixed date makes a month final. She can display `data_refreshed_at` beside the chart, label later hours as incomplete, and query past months again rather than treating one export as settled.